# Completed Intake Form: Describing Claude Opus 4.5 for an Internal Model Registry

**Field: Accepted inputs and produced outputs**
Claude Opus 4.5 takes text and images. It returns text.

**Field: Thinking mode**
Extended thinking. This is the manual mode found on earlier Claude models, controlled with `budget_tokens`. *Reviewer note:* do not enter "adaptive" here. Adaptive thinking leaves the amount of thinking to the model, steered by effort. It belongs to the current lineup, where Claude Fable 5.2, Claude Opus 5.6 and Claude Sonnet 5.6 have it always on and Claude Haiku 5.5 also uses it.

**Field: Effort parameter supported?**
Yes. The default on the Claude API is `high`. *Reviewer note:* a Claude model listed with no default effort value does not support the parameter. For comparison, `high` is also the default for Claude Fable 5.2, and `medium` is the default for Claude Opus 5.6, Claude Sonnet 5.6 and Claude Haiku 5.5.

**Field: Knowledge date**
The form offers one box, but Claude Opus 4.5 has two dates. Its reliable knowledge cutoff, the point through which its knowledge is most extensive and reliable, is May 2025. Its training data cutoff is August 2025. We entered May 2025 and put the later date in the comments, so that the entry lines up with the reliable cutoffs recorded for current models: June 2026 for Claude Fable 5.2 and Claude Haiku 5.5, and October 2026 for Claude Opus 5.6 and Claude Sonnet 5.6.

**Field: Approve for new projects?**
No. Claude Opus 4.5 is deprecated, and Claude Opus 5.6 is the recommended replacement.